The error code `organization_data_location_unknown` appears in a 503 from the Compliance API project and file deletes for the new projects experience, with this body:

```text
Anthropic cannot establish where an organization's data is stored, so nothing was deleted.
```

Its `x-should-retry` header is `false` every time, so do not retry: the same response would come back. The related code `deletion_not_run` differs in that its header can be either `true` or `false`.